**What do I paste over `YOUR_CLIENT_ASSERTION_JWT`?**

*First time unlinking a customer via `auth.claude.com`. I guessed that this placeholder wants my API key.*

It wants a client assertion, which is your Claude Platform OAuth app's client authentication. The assertion is a JWT for your app's **Expected audience**. Anthropic's samples supply it in one of two ways: you paste it in place of `YOUR_CLIENT_ASSERTION_JWT`, or the code reads it from the file that the `CLIENT_ASSERTION_FILE` environment variable names. In Python, the file version looks like this:

```python
import os
from pathlib import Path

assertion_file = Path(os.environ["CLIENT_ASSERTION_FILE"])
client_assertion = assertion_file.read_text().strip()
```

The variable holds a file path and the file holds the JWT. Claude Platform OAuth is in beta, so these details can change.